Marta, a front-end developer, set up Claude Code to format each edited file and then lint it. She listed the two commands as separate hooks, and now the linter sometimes complains about spacing that the formatter fixes a moment later.

Hooks are user-defined commands that Claude Code runs at specific points in its lifecycle, called hook events. When an event fires, Claude Code starts every matching hook in parallel, so listing the formatter first doesn't make the linter wait. Steps that depend on each other belong in one hook. Marta moves both into a single script and registers it once in `.claude/settings.json`:

```json
{
  "hooks": {
    "PostToolUse": [
      {
        "matcher": "Edit|Write",
        "hooks": [
          {
            "type": "command",
            "command": "\"$CLAUDE_PROJECT_DIR\"/.claude/hooks/format-then-lint.sh"
          }
        ]
      }
    ]
  }
}
```